**Q: I use the `compaction` param with `messages.create()`. Surely I just pass the same param to `tool_runner()`?**

That doesn't work: the Anthropic Python SDK tool runner doesn't let you set `compaction` itself. The runner sends many requests in a loop, and with the param set, each of them would compact the conversation again. Schedule a compaction with `runner.compact_before_next_turn()` instead, on a runner from `client.beta.messages.tool_runner()` created with `betas=["compact-2026-09-04"]`. The method takes the same config as the param, so your existing settings carry over.

Check your `context_management` setting before switching. If it contains a `compact_*` edit, `compact_before_next_turn()` raises, so the two ways of compacting can't be combined on one runner.